**Handover note: looking after our development stack next week**

Hi Tomás,

While I'm away you'll be running our self-hosted Claude Managed Agents stack, the Docker Compose one that we use for development only. Here are the habits that will save you time.

Keep two terminals. One is for `docker compose`, and the other is for the `ant` CLI. The `ant` terminal exports `ANTHROPIC_BASE_URL=http://127.0.0.1:8400` so that the CLI talks to our server. If you run `docker compose up` there, Compose hands that variable to the server, which then calls itself instead of the Claude API. You'll notice because every turn fails. Go back to the Compose terminal, where the variable isn't set, and run:

```bash
docker compose up -d
```

That same command, in that same terminal, is how you apply a correction to `.env`. Two corrections are worth knowing.

The first is the Claude API key. If the readiness check reports `upstream` as `failed`, the Claude API rejected the key, so fix `ANTHROPIC_API_KEY` in `.env`. Compose uses the shell's value when the shell sets one, which means an edited file can appear to do nothing. Run `unset ANTHROPIC_API_KEY` before you bring the stack up in that case.

The second is the Docker socket. Workers poll the environment and run sessions in sandbox containers. If none is polling, the agent still replies, yet its tool call never finishes. Read `docker compose logs sandbox` for the workers' log. A worker that can't reach the Docker daemon's socket exits with a message naming `CMA_DOCKER_SOCKET`. Put the daemon's socket path in that variable in `.env`, then run `docker compose up -d` again.

Thanks,
Ingrid